Tickets at an internet service provider are closing fast since a Claude chatbot took over first-line support, but the developer cannot say whether customers leave calmer or angrier than they arrived.

Sentiment maintenance is the metric for that question. It assesses Claude's ability to keep or improve a customer's sentiment over a conversation. Run sentiment analysis tools at two points, the beginning and the end of each conversation, and compare the readings. The benchmark for a Claude support chatbot is maintained or improved sentiment in 90 percent of interactions. A second measure asks customers directly: the customer satisfaction score, or CSAT, reflects how satisfied people are with the chatbot interaction and is usually collected through post-interaction surveys. The provider should aim for a CSAT of 4 out of 5 or higher.